Claude Opus 5.6 has new capabilities in visual and physical work. It can build 3D scenes, simulations, and animated explainers, and it does so by writing code. The model can also reason about physical parts, both how they fit together and how they work together. These abilities come in a model that is built for long-running agentic coding and knowledge work.